Thinking on Claude Sonnet 5.6 can't be disabled. The model accepts only adaptive thinking, in which it determines when and how much to think, and a Messages API request that turns thinking off returns a 400 `invalid_request_error`. This ranks among the main changes for code from Claude Sonnet 5.5, Claude Sonnet 5 or Claude Haiku 5.5. For code from Claude Sonnet 4.6, Claude Sonnet 4.5, Claude Sonnet 4 or Claude Haiku 4.5, the biggest change is that thinking is always on, including in requests that don't ask for it.